**Rerunning an issue gives "already has a session". How do I force it? And is "(picked back up)" in the log bad?**

In the Sentry autofix quickstart for Claude Managed Agents, "already has a session" or "has ended" means this process is already driving a session with that `sentry_short_id` (the per-issue dedupe key), or that session is terminated. Wait for it, or archive it in the Console or from the CLI to run the issue again:

```bash
ant beta:sessions archive --session-id ... < /dev/null
```

"(picked back up)" needs no action, because it is the recovery path. The host restarted or lost its stream, leaving a session without a driver, so `drive()` replayed the event log and carried on.